Two questions remain for the author of a unit-test generator once she can detect file locations outside the repository: what to send back to Claude Opus 5.6 when she rejects one, and which path to hand the writer when she accepts one. Her Python loop streams from the Claude API and runs a `write_file` tool.

A rejected call gets a `tool_result`, the reply matched to the call by `tool_use_id`, with `"is_error": True`. An accepted call runs with the resolved path substituted for the raw one that the model supplied:

```python
target = (ROOT / args["path"]).resolve()  # ROOT = Path.cwd().resolve()
if not target.is_relative_to(ROOT):
    tool_results.append({"type": "tool_result", "tool_use_id": block.id, "is_error": True,
                         "content": "path escapes the project root"})
    continue
tool_results.append({"type": "tool_result", "tool_use_id": block.id,
                     "content": run_tool(block.name, {**args, "path": str(target)})})
```

`run_tool` is her own dispatch function. Passing `{**args, "path": str(target)}` means the location that was checked is the location that gets written.